**`canUseTool` return value for a skipped `AskUserQuestion`**

A `canUseTool` callback in the TypeScript Agent SDK reports that the user skipped a question from the built-in `AskUserQuestion` tool by returning `behavior: "allow"` with an `updatedInput`. That object passes along `input.questions` and sets `answers` and `annotations`, both keyed by the question text.

```typescript
return {
  behavior: "allow",
  updatedInput: {
    questions: input.questions,
    answers: { "Which database should I use?": "The user skipped this question" },
    annotations: { "Which database should I use?": { unanswered: "skipped" } }
  }
};
```

Include the `unanswered` annotation only when `SDKSystemMessage.capabilities` lists `ask_user_question_unanswered_v1`.